**Decision guide: where to add a mid-run instruction in Ruby, with a PHP comparison**

Suppose a user adds a second city while Claude Opus 5.6 is answering a weather question through the beta tool runner, the SDK helper that executes tools and keeps conversation history. In the Ruby SDK, the place where the follow-up is added decides who owns the history.

**Choose stepping when the runner should keep the history.** `next_message` advances one turn and returns only after that turn's assistant message and tool result have been appended. A `feed_messages` call between steps adds the follow-up without taking over, and `runner.params.update(...)` edits request parameters in place.

```ruby
runner = client.beta.messages.tool_runner(
  model: Anthropic::Model::CLAUDE_OPUS_5_6,
  max_tokens: 1024,
  max_iterations: 10,
  tools: [GetWeather.new],
  messages: [{role: "user", content: "What's the forecast for Chicago?"}]
)

message = runner.next_message
runner.feed_messages({role: "user", content: "Also check Miami."})
runner.params.update(max_tokens: 2048)
runner.run_until_finished
```

`feed_messages` takes a splat of messages, not an array.

**Choose a block when your code should own the turn.** Inside an `each_message` or `each_streaming` block, either calling `feed_messages` or reassigning `runner.params[:messages]` takes over message history. The runner then leaves out that turn's assistant message and tool results, and keeping the conversation valid becomes your job.

**The PHP SDK behaves like Ruby's block case.** In its loop, `pushMessages()` and `setMessagesParams()` both make the runner skip the automatic append and continue from the state you supplied, while `getParams()` merely reads. A follow-up pushed during a tool-call turn must be accompanied by the assistant message and a tool result if that turn is meant to count.